With setup finished, Mei, an engineering manager, wants to see a real report today instead of waiting for tomorrow morning. She also expects to reword the agent's instructions after reading it.

In the Sentry triage quickstart (`anthropics/claude-quickstarts`), two commands follow setup:

```bash
uv run python deploy.py
uv run python run_now.py
```

`deploy.py` reads the three IDs from `claude-lock.json`, creates the Claude Managed Agents deployment that holds the cron schedule, and appends `CLAUDE_DEPLOYMENT_ID` to `.env`. `run_now.py` streams a manual run and downloads `TRIAGE_REPORT.md` to `reports/<session_id>/`. Mei should watch the stream for `session.error`, especially `mcp_authentication_failed_error`.

To change the prompt or model later, she edits `agents/sentry-triage.md` and re-runs `./agents/setup.sh`. That publishes the change and re-pins the deployment, which otherwise keeps the agent version it pinned when it was created.